After the second lookup in a chat, a homebrewing supply shop's assistant starts linking hop advice to yeast articles. Its code restarts its list of sources at zero whenever the catalog tool runs.

On the Claude Messages API, content sent as `search_result` blocks is cited with `search_result_location` citations. Their `search_result_index` field is 0-based and counts every `search_result` block in the request, in order of appearance, across all messages and tool results. Blocks placed in a user message and blocks returned by a tool are numbered in the same sequence.

Suppose that the opening message carries two results, the first tool call returns three and the second returns one. The opening results are 0 and 1, the first call's are 2, 3 and 4, and the last one is 5. The fix is one list for the whole request, appended to in conversation order. Each citation also repeats the result's `source` and `title`.